On 2026-06-18, an initial charter was recorded for a Model Context Protocol Interest Group called Primitive Grouping. Two changes followed on 2026-09-21: the group type changed from Interest Group to Working Group, and the name Primitive Grouping was replaced. The result was the MCP Progressive Disclosure Working Group, so the older name refers to the same group.